Errors and result counts are two common questions when checking search charges on a Claude API bill. If a search ends in an error, no charge is made for it. If it succeeds, it registers as a single use regardless of the number of results returned. For example, ten searches of which one failed with an error produce nine billed uses of the web search tool.